Terminal access is one of the things that Claude Code gains when a user runs `claude` in a directory. It extends to any command that the user could run. Build tools, git, package managers, system utilities and scripts are all included. The rule of thumb is that whatever the user can do from the command line, Claude can do too.